The saving from fallback credit, a Claude Platform beta, can be worked out for a request that reads 100,000 tokens from Claude Opus 5.5's cache, is refused, and is retried on Claude Opus 4.8, where the prompt has the same count. Prices are in USD, and the read price differs on other models.

| Retry on Claude Opus 4.8 | Billed as | Rate per million | Cost |
| --- | --- | --- | --- |
| Credit token redeemed | Cache reads | $0.50 | $0.05 |
| No credit token | 5-minute cache writes | $6.25 | $0.625 |